# One-page briefing for managers: automating Safety Case handling

**The situation.** Anthropic can send your organization a Safety Case. From there, your team has 7 calendar days to notice it, look into it, and respond. The count is in calendar days, so weekends use up part of the window.

**What can be automated.** The Safety Cases API exposes the work over HTTP. Tools that your engineers build can discover each new Safety Case, read the messages flagged in it, and submit the response that your team decides on.

**Where it runs.** It is offered on three platforms, in beta on each:

- the Claude API
- Claude Platform on AWS
- Claude Models on Google Cloud (Anthropic managed)

**The prerequisite.** The Safety Cases API is one part of the Compliance API. If the Compliance API is off, turning it on is the first step, whichever platform you use.

**The terms.** The API falls under Enterprise Frontier Safeguards, which is itself in beta. Your use of it rests on your agreement with Anthropic, such as the Internal use only terms, the Commercial Terms of Service, and the Service Specific Terms.

**Questions to put to your engineers.**

1. Which of the three platforms will the tool call?
2. Is the Compliance API already on there?
3. Has a test call that lists Safety Cases returned 200? An empty list counts.
4. Does the tool check often enough to leave reviewers working time inside the 7 days?